**Q: Got a nil pointer panic dereferencing `message.GetRole()` in Go. Claude SDK v2. Can a message have no role?**

It can. In the Go SDK v2 (API version `2026-10-21`), `MessageParam` is a union with the fields `OfUser`, `OfAssistant`, and `OfSystem`. `GetRole()` returns a pointer to the role as a `string`, and that pointer is `nil` when none of the fields is set. Check for `nil` before dereferencing.

When you want the content as well, test the union field directly:

```go
if message.OfUser != nil {
	blocks = message.OfUser.Content
}
```

Comparing against v1's constants is no longer possible. The `MessageParamRole` and `BetaMessageParamRole` types were removed together with their constants, including `anthropic.MessageParamRoleUser`.